Questions about classification, overtime, meal and rest breaks, leave or final pay call for an answer tied to a particular state or country. Anthropic's anthropics/claude-for-legal repository on GitHub includes a skill for this work, designed so that the governing rule is looked up and cited, not recalled. That skill is named wage-hour-qa, and it ships as part of the employment-legal plugin.